**Must I enumerate every subdomain in a Claude Tag host rule? And which field limits it to certain URLs?**

Enumeration isn't necessary: a wildcard host makes a domain entry (a Bundle's allow or block rule) match subdomains. To match only some paths, add path patterns. Both belong in the entry's `match` object, as `hosts` and `path_patterns`, next to `ports`, `methods`, and `condition`.

Path limits have side effects. If an entry allows only some paths on a host, Agent Proxy, Claude Tag's network layer, refuses unmatched requests to that host. On the blocking side, covering only part of a host is less dependable and can break some tools. The Claude Tag API is in beta and restricted to Claude Enterprise organizations.